**Claude Code Base Action: the Bedrock endpoint URL**

The Claude Code Base Action (`anthropics/claude-code-base-action`) runs Claude Code in GitHub Actions workflows and can use Amazon Bedrock as its provider. In that case the Bedrock API endpoint URL is constructed automatically from the `AWS_REGION` environment variable. For the region `us-west-2`, the result is:

```
https://bedrock-runtime.us-west-2.amazonaws.com
```

Setting the `ANTHROPIC_BEDROCK_BASE_URL` environment variable overrides the automatically constructed URL.